**Getting Claude's budget chart out of the chat and into a meeting**

*Chart looks good. How do I use it with the board? Screenshot?*

You have two better options for a budget scenario chart that Claude drew in a Claude app chat. For a slide, hover over the chart to bring up options for copying it as an image, then drop that into your board deck. To present live, ask Claude to turn the chart into an artifact, a version you can pull up during the meeting and click through scenario by scenario while the board watches. Pick the image for a deck and the artifact when you want to keep the clicking.